A developer writing the Go backend of a recipe import service needs to sort error events for her alerts. Her handler treats every error alike and assumes the agent's background work always survives one.

In Claude Managed Agents (beta), an `exhausted` error has a precise definition: it is a `session.error` event whose `retry_status` has the type `exhausted`. Go and C# name the field `RetryStatus`, while Java and PHP name it `retryStatus`. Her Go handler should check that field's type.

The type alone doesn't settle what happens next in a session with async tools, where the agent makes tool calls from scripts. After most stops, the events that halt a turn, scripts stay open. Some `exhausted` errors aren't stops, though, and they end the scripts. One example occurs when the thread isn't allowed to run or to use its model.